Authorization servers count as receivers of the agent identity key set when a self-hosted Claude Managed Agents server uses workload authorization grants. That status applies in both a planned signing key change and a leak, and it extends to the client registration for each `client_id` setting. Each time you publish a key set, meaning the public keys that verify your server's tokens, send it to the administrator of every authorization server.